Eager to move on, the lone infrastructure engineer at a used-bike pricing tool has already picked a name for a replacement Google Cloud Storage bucket and made an empty folder for it. The goal is to get the company's Claude storage onto a different encryption key.

One step comes before any of that. For customer-owned storage in Enterprise Frontier Safeguards (beta) on Google Cloud Storage, wanting another key is a reason to contact your Anthropic account team first. The same holds when the bucket's default key was changed and can't be returned to the one it had at activation.

After that conversation, the engineer registers a new bucket under a new name and applies a new setup file from a new empty folder. Editing the existing bucket's default key is no shortcut, because Anthropic compares it with the activation key on every attach to a workspace.